**Omitted entry `speed`: server-side versus client-side, on a model without fast mode**

An omitted `speed` on a fallback entry doesn't mean the same thing in the two fallback methods of the Claude API. Take a refused request that set `speed: "fast"` and a fallback model that has no fast mode. Server-side fallback, where the API retries, runs the attempt at standard speed. Client-side fallback, where the SDK's middleware retries, sends the request at `"fast"` again and receives a 400 error. Setting the client-side entry's `speed` to `null` avoids that error.